**How to write an inventory record for a Claude Haiku 4.5 dependency**

Teams that call several models often keep one record per model. These steps fill in the record for an application that reaches Claude Haiku 4.5 through both the Claude API and Amazon Bedrock's `bedrock-runtime` endpoint, the home of the InvokeModel and Converse APIs.

1. **Enter both Claude API names.** The pinned snapshot is `claude-haiku-4-5-20251001`. The name `claude-haiku-4-5` is a convenience alias that resolves to that snapshot, so a code search for usage should cover both strings.
2. **Give `bedrock-runtime` its own field.** That endpoint expects the Bedrock-style ID `global.anthropic.claude-haiku-4-5-20251001-v1:0`, not the Claude API ID. The integration is explained at https://platform.claude.com/docs/en/build-with-claude/claude-on-amazon-bedrock-legacy.
3. **Copy the lifecycle wording exactly.** The status is Active (legacy), and retirement is "not sooner than October 15, 2026". That date is the earliest possible retirement, so name the field accordingly.
4. **Note where to recheck.** The Model deprecations page lists lifecycle status and retirement commitments for every Claude model.
5. **Name the successor.** Anthropic suggests considering a migration to Claude Haiku 5.5.

The finished record is the team's own YAML file, not an API payload:

```yaml
model: Claude Haiku 4.5
claude_api_snapshot: claude-haiku-4-5-20251001
claude_api_alias: claude-haiku-4-5
bedrock_runtime_id: "global.anthropic.claude-haiku-4-5-20251001-v1:0"
status: Active (legacy)
retirement_not_sooner_than: 2026-10-15
lifecycle_page: https://platform.claude.com/docs/en/about-claude/model-deprecations
successor: Claude Haiku 5.5
```